A junior developer named Tomasz has inherited a folder of Word templates full of curly-brace markers. Some begin with a "d", others with a "c", and several documents must also go out in more than one language. He needs help reading them before he edits anything.

These are Carbone templates, and the Carbone Skill in the Claude plugin marketplace covers their syntax. Carbone is a declarative templating language with two kinds of tag that match what Tomasz sees:

```
{d.path}
{c.path}
```

The first form is a data tag and the second is a complement tag. According to its listing, the skill covers the full syntax, which also includes aliases, i18n (internationalization) translations and in-template options. With the Carbone Skill installed, Tomasz can ask Claude about both tag types and about translations for the multilingual documents.